**Two clocks in a Claude response, and the one that fast mode moves**

A reader waiting on a model's reply experiences two separate delays. Time to first token (TTFT) is the pause before any text appears. Output tokens per second (OTPS) is the pace at which text arrives once it has started. Fast mode on Claude Platform acts on the second measure only. It raises OTPS to as much as 2.5 times the standard-speed rate, and the opening pause gets no shorter. Fast mode is compatible with streaming messages, and a streamed reply is where the quicker pace is easiest to see.

The gain comes from how the model is served. A fast mode request reaches the same model, run with a faster inference configuration, so intelligence and capabilities stay as they were. The feature is opt-in and carries premium pricing.

With the Anthropic Python SDK, opting in for Claude Opus 5.5 adds a single argument to a normal Messages API call:

```python
import anthropic

client = anthropic.Anthropic()

response = client.messages.create(
    model="claude-opus-5-5",
    max_tokens=4096,
    speed="fast",
    messages=[
        {"role": "user", "content": "Explain how a B-tree splits a full node"}
    ],
)

for block in response.content:
    if block.type == "text":
        print(block.text)
```

The loop walks the content blocks of the response and prints those whose type is `text`, exactly as it would at standard speed.

Data handling follows from the same design. Since fast mode is the ordinary Messages API endpoint with faster inference behind it, it is eligible for zero data retention (ZDR), and ZDR applies whichever speed setting a request uses. Restrictions apply to Covered Models.